Order matters when an Android app expects JavaScript callbacks from Zoom Virtual Agent running in a WebView: the handlers have to be initialized first. The app registers a JavaScript bridge covering `exitHandler`, `commonHandler` and `support_handoff`, and initializing handlers before expecting those JS callbacks is listed as a hard guardrail. Both instructions come from `virtual-agent/android`, a skill in the partner-built Zoom plugin in Anthropic's knowledge-work-plugins repository.